**I'm new to this plugin and keep finding Unsplash images I might want later. Does it have some way to save them?**

Bookmarks serve that purpose, and the Unsplash plugin for Claude lists four bookmark tools. Use `add_asset_to_bookmarks` to put an asset in your bookmarks and `get_bookmarks` to retrieve them. Two tools handle removal: `delete_asset_from_bookmarks` and `delete_bookmarks`. The plugin's tool list in the Claude marketplace also includes `create_collection_from_bookmarks`, which links the bookmark tools to the plugin's collection tools.